`availableModels` set in Claude Code managed settings narrows which overrides count for an Anthropic model ID passed through `--model`, `ANTHROPIC_MODEL`, or an `ANTHROPIC_DEFAULT_*_MODEL` variable. Only `modelOverrides` from managed settings apply to those IDs, and Claude Code ignores overrides from user or project settings. An ID that the managed allowlist excludes is never resolved through `modelOverrides`, whichever settings source holds the entry. This managed-source restriction requires Claude Code v2.1.200 or later.